**The order of steps for a custom tool request**

When a Claude Managed Agents agent asks for, say, an application's own order-lookup tool, the client's work has a sequence: find out whether the call should be run, and only if so, run it and return the output in a `user.custom_tool_result` event. Code that jumps directly to execution skips the first step. The answer to that first question is on the request itself, in the `evaluated_permission` field of the `agent.custom_tool_use` event.